Samir built a coaching app where each client connects their own Zoom account. He saved only the access tokens, and now he wants to find out what each one is allowed to do.

According to the Authorization Patterns reference in the Zoom plugin for Claude, scopes (the named permissions on a token) are returned during the OAuth token exchange, not from API calls. For User OAuth tokens they cannot be retrieved from an opaque access token. The app must store the response's `scope` value, such as `"user:read meeting:write ..."`, in its database alongside the token when it receives it.

The reference's example `getTokenInfo` function, which returns a token's scopes, throws an error for such tokens:

```javascript
throw new Error(
  'User OAuth token scopes must be stored during token exchange. ' +
  'Cannot retrieve scopes from an opaque access token.'
);
```

Samir changes his token exchange code to save `scope`.